The four-directions prompt is the recommended way to get meaningfully different designs across runs of Claude Sonnet 5, a model that does not accept `temperature`:

```text
Before building, propose 4 distinct visual directions tailored to this brief (each as: bg hex / accent hex / typeface, plus a one-line rationale). Ask the user to pick one, then implement only that direction.
```

Each proposal lists a background color, an accent color, a typeface, and a short reason. The prompt breaks the model's default style and gives the user control over the result.